**`inference.list_models`**

`inference.list_models` controls whether a self-hosted Claude Managed Agents server on Amazon Bedrock reads Bedrock's model lists. The server reads them so that agents can use a model newer than the server's release, and doing so takes `bedrock:ListFoundationModels` and `bedrock:ListInferenceProfiles` on resource `*`. Setting the value to `false` skips the step.

```yaml
inference:
  provider: bedrock
  region: us-east-1
  list_models: false
```